After a refusal from the Claude API, an application may send the work to a second model and want credit for the first attempt. Claude Platform handles this with a token that the refused response can carry and that the retry redeems. The feature is called fallback credit redemption. It is a beta, enabled with the header `fallback-credit-2026-07-01`, and the result of each redemption shows up in `usage.fallback_credit`.